A data engineer named Olu uses Claude Code through Amazon Bedrock. His team never fixed any model versions, and he's puzzled: the model he gets isn't the latest release, and a colleague's session selected one their AWS account hasn't enabled.

Both symptoms trace to unpinned aliases. On a cloud provider, when versions aren't pinned, Claude Code's model aliases resolve to its built-in default for that provider. That default can lag the newest release, and it may not yet be enabled in your account.

The remedy is to pin specific versions with `ANTHROPIC_DEFAULT_FABLE_MODEL`, `ANTHROPIC_DEFAULT_OPUS_MODEL`, `ANTHROPIC_DEFAULT_SONNET_MODEL`, and `ANTHROPIC_DEFAULT_HAIKU_MODEL`. The same advice covers Google Cloud's Agent Platform, Microsoft Foundry, and Claude Platform on AWS. With versions pinned, Olu's team determines when its users move to a new model.